**Send request** submits the **Request higher limits** form on Claude Platform on AWS, and it can end in an error for two reasons. One is an IAM principal without `aws-external-anthropic:CreateAccountRateLimitIncreaseRequest`. The other is an organization that has HIPAA readiness enabled, a Zero Data Retention (ZDR) arrangement, or customer-managed encryption keys (CMEK) turned on. There the error can occur even when the principal holds that action and `aws-external-anthropic:ListAccountRateLimitIncreaseRequests`. Such an organization gives the same details to its Anthropic account representative or to Anthropic support at support.claude.com.